Two questions come up early when debugging a Claude Code mod: did it load, and which events does it handle? The debug log answers both at once, because a mod that loaded has a line naming it with its events at the end. For a mod named `first-mod`, look for something like `hooks module first-mod@inline loaded (worker, environment 2, tier user); events: session.start,tool.call,command.run,ui.render`.